A customer who wants full feature parity with the Claude Platform, reached through Google Cloud, has two Claude offerings on Google Cloud to choose between, and Anthropic points to one as the best fit. It was built for day zero access to every Claude Platform feature, whether in beta or generally available. Anthropic operates it under the name Claude Models on Google Cloud (Anthropic managed).